# The Practice Profile in the Litigation Counsel Plugin

The Litigation Counsel Plugin (litigation-legal), part of Anthropic's claude-for-legal repository, supports in-house counsel who manage a portfolio of matters. Its house settings, covering risk calibration, dispute landscape and house style, live in a file called the practice profile:

```
~/.claude/plugins/config/claude-for-legal/litigation-legal/CLAUDE.md
```

Each skill in the plugin reads this file before anything else, so the profile is the common starting point for all of them. For that reason the plugin's README gives a specific instruction about change: when risk appetite shifts or new outside counsel is brought on, the update belongs in the profile. In the README's words, "update it — don't paper over it in individual matters."

The profile is not fixed at the moment of setup. It improves as the plugin is used, because skills tell the user when an output relied on a default that should be tuned. Three routes exist for making a change. The user can re-run setup, edit `CLAUDE.md` directly, or tell a skill to record a new position.

One layout convention makes the file easier to reuse. The first section of the profile is `## Company profile`. Someone who also runs other `-legal` plugins from claude-for-legal can copy that section across to them and avoid entering the same context a second time.